Homeowners talk to a smart thermostat app, and Claude turns requests like "make it warmer upstairs" into calls to a heating function. The app's code takes the arguments Claude produced and sends them straight to the device, with no check in between.

That missing check matters. An application running tools for the Claude API should always validate tool inputs before execution. The tool's `input_schema`, the JSON Schema describing its arguments, tells Claude what to send, and the application confirms what arrived. For the thermostat, the handler can confirm that required fields are present, that `unit` is one of the `enum` values `celsius` or `fahrenheit`, that the room exists, and that the temperature lies in a range the device accepts.

Only input that passes should reach the hardware. When a value fails, the handler skips execution and returns an informative error message so Claude can adapt.